When Cowork tasks seem slow and an admin wants to locate the bottleneck, the time may be going to requests to Claude or to the tools being run. Cowork's OpenTelemetry export, a Team and Enterprise feature, supports checking both. API request durations, reported in milliseconds in the `duration_ms` attribute, cover the first case, and tool execution times cover the second. Following these two measures in the exported events is how performance monitoring works for Cowork.